**Get File Metadata across four platforms**

Claude's beta Get File Metadata endpoint has example requests for four platforms, and each authenticates in its own way:

- Claude API at `api.anthropic.com`: an API key sent as a Bearer token
- Claude Platform on AWS: SigV4 request signing
- Google Cloud, Anthropic managed: a gcloud access token sent as a Bearer token
- Microsoft Foundry: an `api-key` header

All four examples end their URL with `/v1/files/$FILE_ID` and send `anthropic-version: 2026-10-21`.